**What tracing a Managed Agents session requires**

Reading the OpenTelemetry spans of a Managed Agents session with the Anthropic Python SDK, as the October 13, 2026 Claude Cookbook tracing notebook does, assumes that you know the Managed Agents basics and have been granted access to the Managed Agents beta. Running that part of the notebook sets up one brief session and a cloud environment. Its Managed Agents calls carry a beta header whose value is `managed-agents-2026-04-01`.

```python
BETAS = ["managed-agents-2026-04-01"]  # beta header for the Managed Agents calls
```